**I trimmed the cloudflared command in my manual MCP tunnel install, thinking the token was all it needed. Now every request gets a 503. Why?**

Check whether `--url` is gone. In the manual Docker Compose flow for MCP tunnels on Claude Platform (research preview), no ingress rules are pushed to cloudflared, the container that runs the tunnel and forwards incoming requests. The `--url` flag is therefore required to give it a forwarding target. Without it, cloudflared has no route and answers each request with a 503.

Restore the reference settings on the `cloudflared` service:

```yaml
command: tunnel --no-autoupdate run --url http://localhost:8080
environment:
  - TUNNEL_TOKEN
network_mode: "service:mcp-proxy"
```

`TUNNEL_TOKEN` comes from the host environment, and the `network_mode` line lets `localhost:8080` reach the proxy.